**Including prompts, responses or tool data in the export**

Message text, tool inputs and outputs, and inference bodies can be sent from Claude Desktop on third-party (3P) to your own OpenTelemetry collector. Their only destination is the address in `otlpEndpoint`, and none of this content goes to Anthropic. Five categories are available: `rawApiBodies`, `toolContent`, `toolDetails`, `assistantResponses` and `userPrompts`. List the ones you want as an array, such as `["assistantResponses"]`, and set that array as the value of `otlpContentCapture`.